On a concert-ticketing help desk, a PHP handler queues requests whenever Claude is overloaded. One response body says `overloaded_error`, but the `OverloadedException` block is skipped and `InternalServerException` runs instead. That response had status 503.

Claude API SDK error classes and status checks go by HTTP status and error code, not by the `error.type` value in the JSON body. The overloaded class belongs to status 529, so a 503 with `overloaded_error` counts as a 5xx, not as a 529.

To handle errors by `error.type`, read it from the error:

| SDK | Accessor |
| --- | --- |
| Python, TypeScript, Ruby | `type` |
| C# | `Type` |
| Go | `Type()` |
| Java | `type()` |
| PHP | `getType()` |
| Rust | `error_type()` |

The help desk can catch `APIStatusException`, which covers every error response, and check `getType()`.